A Portland furniture maker needs a call with a new wholesale lead. His calendar stores events with a -04:00 offset while labelling them Pacific. If Claude checks that the slot is empty, is the hour settled too?

No. In Anthropic's Small Business plugin, the chain-seams guide treats these as two checks. Verifying that a calendar slot is free sits on top of the guide's time-zone rule and does not replace it.

The order is fixed. Claude first resolves the hour by the timestamp's offset, which the guide trusts over the wall-clock digits or a contradicting `timeZone` label. In the guide's example, an 11:00 event at -04:00 is 08:00 in Portland. Claude then verifies that the slot is genuinely free by reading the day's actual events, because the scheduling tool `suggest_time` can report a day as available when it has a real conflict.